**Q: Enterprise-search dedup: newest copy wins?**

Not first. In Anthropic's enterprise-search plugin (anthropics/knowledge-work-plugins), the knowledge-synthesis skill ranks recency third when the same information exists in multiple sources. Its stated order is:

```
1. The most complete version (fullest context)
2. The most authoritative source (official doc > chat)
3. The most recent version (latest update wins for evolving info)
```

Completeness comes first, so Claude is told to prefer the version with the fullest context. Authority comes second, which places an official document ahead of a chat message. Recency is the third criterion, and the rule that the latest update wins applies to information that is evolving.